# Worked example: comparing two polls of one Message Batch

The Message Batches API runs groups of Claude Messages requests asynchronously. This example reads two snapshots of the same four-request batch from the Claude Cookbook tutorial of October 8, 2024. Both came from this beta call in the Anthropic Python SDK, which returns a `BetaMessageBatch` object:

```python
import anthropic

client = anthropic.Anthropic()
print(client.beta.messages.batches.retrieve("msgbatch_011FAkvqkL8pEskdyS3xdmNW"))
```

| Field | First poll | Last poll |
|---|---|---|
| `id` | `msgbatch_011FAkvqkL8pEskdyS3xdmNW` | unchanged |
| `type` | `'message_batch'` | unchanged |
| `cancel_initiated_at` | `None` | `None` |
| `created_at` | 2024-10-08 00:23:58 UTC | unchanged |
| `expires_at` | 2024-10-09 00:23:58 UTC | unchanged |
| `ended_at` | `None` | 2024-10-08 00:24:27 UTC |
| `processing_status` | `'in_progress'` | `'ended'` |
| `request_counts` | `processing=4, succeeded=0` | `processing=0, succeeded=4` |
| `results_url` | `None` | filled in |

**Step 1: recognize the object.** The `msgbatch_` prefix on the ID and the `type` value `'message_batch'` both mark it as a batch. The table lists all nine fields that the object showed.

**Step 2: find what changed.** Four fields differ between the snapshots: `ended_at`, `processing_status`, `request_counts` and `results_url`. The other five kept their values.

**Step 3: read the results address.** An ended batch's URL follows the pattern `https://api.anthropic.com/v1/messages/batches/{batch_id}/results`. Substituting this batch's ID gives the value that the last poll printed:

```
https://api.anthropic.com/v1/messages/batches/msgbatch_011FAkvqkL8pEskdyS3xdmNW/results
```